**A web fetch is blocked with no prompt in auto mode**

In Claude Code's auto mode, a WebFetch request can be stopped without any permission prompt appearing. The general remedy is to add an allow rule for the domain to a settings file:

```json
{"permissions": {"allow": ["WebFetch(domain:example.com)"]}}
```

When the block came from the classifier, which reviews fetches in auto mode, you have an additional option in the terminal. Run `/permissions`, approve the fetch so that Claude can try again, and look for it under the tab labeled **Recently blocked**.